**Policy hold** is the label that the Claude plugin directory's validation report gives a finding whose result is "Held for a reviewer". You can still submit the plugin from the developer portal, and an Anthropic reviewer then reads the held version before it can go live. A hold isn't a rejection. The scan, which runs after submission on each new commit that the directory picks up, can raise the same hold again on each new version.